**Q: Our ops team is split between Google and Microsoft. What does Anthropic's Operations plugin include for mail and for office apps?**

Mail is covered on both sides. For the email category, which plugin files call `~~email`, the Operations plugin in Anthropic's knowledge-work-plugins repository includes servers for both Gmail and Microsoft 365, and it lists no other options. The office suite category, `~~office suite`, differs: Microsoft 365 is the only included server, and Google Workspace is named as another option. These `~~` names are placeholders for whichever tool the user connects. Any MCP server, meaning a connector to a tool, works within its category, so the Google side of your team can connect a Google Workspace server for `~~office suite`.